**`resource_link` blocks as Claude sees them**

`resource_link` is a block type that a Claude Agent SDK custom tool can place in the `content` array of its result, alone or mixed with other block types such as `text` and `image`. Claude receives each one as a text block. That text contains three pieces of the link: its name, its URI, and its description.